**Several of us send invites, and I'd love to see who sent which. Does the API tell me when it was a person?**

Yes, read `created_by` in the response of the Claude API's Create Invite endpoint (POST `/v1/organizations/invites`). When a User sent the invite, it looks like this:

```json
"created_by": {
  "type": "user_actor",
  "user_id": "user_01WxYzAbCdEfGhJkMnPqRsTu"
}
```

The `type` is always `"user_actor"` for a User, and `user_id` is the sender's ID. Check `type` before reading `user_id`, because other senders have other shapes: `service_account_actor` with `service_account_id`, `admin_api_key_actor` with `admin_api_key_id`, `api_actor` with `api_key_id`, and `anthropic_actor` for Anthropic staff, whose `email_address` is always null. The whole `created_by` field is null if the sender isn't recorded.